The top-level `capabilities.code_execution` entry in Claude's Models API covers one narrow ability. It reports whether code that runs inside the code execution tool, Claude's sandbox for Bash commands and file operations, can call the other tools included in the same request. Programmatic tool calling is the feature that works this way. Whether the model accepts the code execution tool at all is reported separately, in `capabilities.server_tools.code_execution.supported`.